**Questions and answers: documents, calendars and runbooks in the Agent SDK workshop's freeform breakout**

These answers concern the JSON files that participants place in `02-breakouts/freeform/data` for the freeform breakout of Anthropic's Agent SDK workshop.

*Does the `knowledge` tool category need both of its files?*
No. It reads `knowledge_base.json` and/or `documents.json`, so either file or the pair will do. Each is an array of objects with `id`, `title`, `body` and an array of `tags`.

```json
[{"id": "kb-1", "title": "Booking a room", "body": "Rooms are booked a day ahead.", "tags": ["office"]}]
```

*How are dates and times written for the `schedule` category?*
In `calendar.json`, the date and the time are separate fields. The `date` follows `YYYY-MM-DD` and the `time` follows `HH:MM`. An entry also carries a `title`, an `attendees` array and `notes`.

```json
[{"date": "2025-03-14", "time": "09:30", "title": "Team sync", "attendees": ["Ana", "Raj"], "notes": "Bring updates"}]
```

*Where does a step-by-step procedure for an incident belong?*
A procedure of that kind is a runbook, and runbooks have their own file, `runbooks.json`, in the `ops` category. The shape differs from a knowledge entry: in place of `body` and `tags` it has a `summary` and `steps`.

```json
[{"id": "RB-...", "title": "...", "summary": "...", "steps": ["...", "..."]}]
```

*Is `steps` one block of text?*
It is an array of strings, not a single string.

*Which of these three shapes shows an ID prefix?*
Only the runbook does, with `RB-`. The knowledge shape shows an `id` with no prefix, and the calendar shape has no `id` field.